**Q: When a hard question arrives, I just switch `output_config.effort` to "high" on the next Claude API request. That's the right way, isn't it?**

No. Changing the top-level `output_config.effort` invalidates your cached messages. On Claude 5.5 models with adaptive thinking, leave the top-level value alone and raise effort with a system message placed just before the user message that needs more care. This form uses a beta and keeps the prompt cache. In Python:

```python
EFFORT_BETA = "mid-conversation-output-config-2026-07-01"

# Sent unchanged with every request
extra = {"betas": [EFFORT_BETA], "output_config": {"effort": "low"}}

# Just before the hard turn
history.append({"role": "system", "content": [], "output_config": {"effort": "high"}})
history.append({"role": "user", "content": hard_question})
```

Here `history` is your message list and `hard_question` is the user's text. The pattern doesn't work with Haiku 5.5's thinking off or Sonnet 5.5's `between_tools` setting.